Two switches need to be confirmed as on when a Claude Enterprise admin prepares for unified Claude, the combined chat and Cowork experience: Chat, and "Cloud code execution and file creation". Alongside that confirmation, the admin looks over how the organization has configured Efficient mode, approvals, remote control, sharing, connectors and network egress. In the four-stage rollout plan, this work is stage 2, called check settings.